**Does a file converter need the internet?**

A bookkeeper's technically minded partner set up two helpers for her AI application: one reformats spreadsheets on disk, and the other fetches exchange rates from a single online service. He notices that both are free to connect anywhere.

Both are local Model Context Protocol (MCP) servers, and a local process normally has unrestricted egress, meaning outbound network access. That turns any overcollection or compromise into data loss. Servers without a network need should run with egress disabled, and the rest should have a known list of destinations.

For the spreadsheet server running in a container, disabling the network is one flag:

```
--network=none
```

For the exchange rate server, he notes the expected destinations and restricts it to them with an outbound-filtering firewall or an egress proxy with a domain allowlist. Traffic anywhere else is a signal worth investigating.